**Giving Claude a picture and an instruction together**

A transcription request needs both the picture and words that say what to do with it. In the Anthropic Python SDK, both travel in one user message whose `content` is a list of two blocks. One carries the base64-encoded file (`base64_string` below), and the other carries the prompt.

```python
message = {
    "role": "user",
    "content": [
        {
            "type": "image",
            "source": {"type": "base64", "media_type": "image/jpeg", "data": base64_string},
        },
        {"type": "text", "text": "Transcribe this form exactly."},
    ],
}
```

These two items are called the image block and the text block, and the Claude Cookbook's transcription recipe orders them image first.